Push access alone won't bring a GitHub Enterprise Server repository into a one-to-one conversation with Claude, and neither will the app installation alone. The sender's GitHub Enterprise account must be able to push to the repository, and the GitHub App your organization created must be installed on the instance with that repository included. Claude Tag requires both before adding a registered host's repository to a direct message session.